On Friday afternoon, an open-source maintainer named Chiara gave her agent the prompt "improve this codebase" and went for coffee. It was still working when she came back. Her earlier, narrower requests had all wrapped up without trouble, so she suspected a bug.

This is expected behavior in the Claude Agent SDK (TypeScript and Python) when no limits are set. Without a turn or budget limit, the agent loop runs until Claude finishes on its own by producing a response with no tool calls. That is fine for well-scoped tasks, but it can run long on open-ended prompts like hers. Chiara has two ways to bound it: `max_turns` / `maxTurns` caps the number of passes through the loop, and `max_budget_usd` / `maxBudgetUsd` caps them by a spend threshold. For production agents, a budget is a good default.